The `[EXEC_NO_INPUT]` error in Claude Desktop SSH remote sessions says that commands on the remote host get no input, and a one-line test checks a host for it. Run this in a terminal on the device where Claude Desktop is installed, substituting your own user and host:

```bash
echo hi | ssh user@build01.corp.example.com cat
```

The test prints `hi` if commands on that host get input.